A museum archive tool sends illustrated exhibition catalogs to the Claude API as PDFs. Its developer is choosing between `claude-opus-5-6` and `claude-sonnet-5-6` and worries that pictures of the pages might consume an unpredictable number of tokens on one of them.

There is a fixed ceiling. PDF support converts each page into an image, and that image uses at most 1,568 visual tokens on every Claude model. The reason is that the API fits page images within the limits of the Standard resolution tier. A 40-page catalog thus needs no more than 40 × 1,568 = 62,720 visual tokens, whichever of the two models is picked. This cap covers only the image part. The text extracted from each page is counted in addition, typically 1,500–3,000 tokens per page depending on content density, so the budget should include both amounts.